**Questions and answers: the evidence behind Anthropic's prompt improver**

*What was launched, and when?*
Anthropic introduced prompt improvement and example management inside the Anthropic Console, its developer console, on October 14, 2024. The company said these features make it easier to use prompt engineering best practices and to build more reliable AI applications. The prompt improver is the feature that has Claude refine an existing prompt.

*Did Anthropic measure an accuracy gain?*
Yes, on one multilabel classification test. Claude 3 Haiku was given 500 Wikipedia articles and titles and had to match titles to a sentence drawn at random from an article. Anthropic reported that accuracy rose by 30% compared with the original prompt.

*Was instruction following tested?*
A separate summarization test used ten Wikipedia articles and an instruction to keep each summary within a specific word count range. Once the prompt had been run through the improver, adherence to that instruction was 100%. Anthropic attributed this result to Claude without naming a model version.

*Did a customer report using it?*
Kapa.ai did. The technology company converts technical knowledge bases into production-ready AI assistants, and it used the prompt improver to migrate multiple critical AI workflows to Claude. According to co-founder Finn Bauer, the tool streamlined Kapa.ai's migration to Claude 3.5 Sonnet and let the company reach production faster.